A managing director at a boutique advisory firm has just learned that a family-owned packaging company may hire her team to find it a new owner. Before the first meeting she needs an organized picture of who could plausibly acquire the business.

The buyer-list skill in the Investment Banking plugin of Anthropic's GitHub repository anthropics/financial-services is built for this job. It builds and organizes a universe of potential acquirers for sell-side M&A processes, meaning mergers and acquisitions work done on behalf of the seller. The skill identifies strategic buyers and financial buyers, assesses how well each one fits, and prioritizes outreach. Its stated uses are preparing for a sell-side mandate, building a buyer universe, and evaluating potential partners. The director's situation is the first of those three uses.